`skillScanningEnabled`, a Claude Desktop managed configuration key, changed in two releases in December 2026. In v20.3155.1 (2026-12-24), a skill containing Office files, most kinds of programs, or most archives other than .zip could now be saved, and it came with a caution. In v20.10192.0 (2026-12-29), the scan was extended so that it also covered plugins that people upload.